The session cost figure in Claude Managed Agents, `list_cost` on the session's `usage` field and in the `session.usage` event, is not the sum of the `list_cost` values of its threads. It includes something extra, namely session running time. It is also rounded independently, as is every thread's figure. These two causes together explain the difference from a thread-by-thread sum, and the session value is the authoritative one.